**Q: I'm new to writing MCP tools. I want one of my tool's arguments to show up as an HTTP header. Is there a metadata block somewhere where I declare that?**

There is no separate block. Under SEP-2243 (created 2026-02-04, Final), which standardizes HTTP headers for the Model Context Protocol's Streamable HTTP transport, you put the `x-mcp-header` extension directly inside the JSON Schema of the property you want mirrored, within the tool's `inputSchema`. The mapping then sits beside the parameter it affects, so anyone reading the schema sees immediately which parameter is mirrored. Developers don't have to cross-reference the schema against a metadata structure outside it. Because the SEP is preserved as a historical record, check the current MCP specification for present-day requirements.